**The one-level delegation rule in Claude Managed Agents**

The one-level rule restricts an agent to delegating to a single level of agents. In Claude Managed Agents multiagent orchestration (beta), an agent listed in `subagents.predefined_agents` or `workflows.predefined_agents` can't have its own `multiagent` block set. `multiagent` is the part of an agent definition that configures handing work to other agents. A create or update request that references such an agent fails with a 400 validation error. These lists come with the `multiagent_20261001` type, which Amazon Bedrock doesn't support.